Slower tokens do not always mean slower tasks. A more intelligent configuration sometimes has the better latency, most often at p90 and p99, since better-planned tool calls mean fewer rounds on the most complex requests. Comparisons can also mislead when a single prompt is reused, because smaller models usually require instructions that the current model infers, while larger models obey literally what a smaller one was ignoring. Iterating a few times on a candidate's failing cases is a cheap step before dropping it. Anthropic's September 2, 2026 commerce agents guide names these as the two common surprises in a model sweep.